# Troubleshooting: MCP stdio clients and legacy servers

These entries cover Model Context Protocol (MCP) clients on the stdio transport, specification 2026-07-28, that connect to legacy servers. A legacy server requires the `initialize` handshake, while modern versions use per-request metadata. The `server/discover` request is the probe that tells the two apart.

## The fallback to `initialize` works with one legacy server but not another

**Likely cause:** the client supports both eras, but its fallback is triggered by one particular JSON-RPC error code. Legacy servers do not agree on how to answer an unknown request that precedes `initialize`. Many return `-32601` or `-32602`, the error is defined by each implementation, and a server may give no reply at all.

**Fix:** remove the comparison against a single code, since the fallback MUST NOT be keyed that way. Treat the server as legacy when the probe returns an error that is not a recognized modern one, or when a reasonable timeout passes without a response.

## A modern-only client's `tools/call` was accepted by a legacy server

**Likely cause:** the client went straight to `tools/call` without probing. Some legacy servers do not validate that `initialize` came first. Since `tools/call` is era-ambiguous, such a server handles it under legacy semantics and does not reject it for arriving early.

**Fix:** send `server/discover` first. A client limited to modern versions is not obliged to probe, but doing so is RECOMMENDED for this reason: against a legacy server, the probe turns an ambiguous situation into a deterministic failure.